A backend contractor starts Claude Code through a small wrapper script that does two jobs: it stops conversations from being compacted automatically as the context fills, and it sends API traffic through her client's proxy. She is tired of maintaining it.

Both jobs fit in Claude Code's `env` setting, which sets environment variables for every session and its subprocesses. In her user settings, `~/.claude/settings.json`, she adds:

```json
{
  "env": {
    "DISABLE_AUTO_COMPACT": "1",
    "ANTHROPIC_BASE_URL": "https://proxy.example.com"
  }
}
```

`DISABLE_AUTO_COMPACT` turns automatic compaction off, and `ANTHROPIC_BASE_URL` routes API requests through the proxy, whose real address replaces the example. Values are strings, so `"1"` keeps its quotes. While the variable has compaction off, the `autoCompactEnabled` setting cannot turn it back on.